**Auditing a model allowlist for structured outputs**

A service lets its users pick a Claude model from a configuration file, and every request relies on structured outputs, the Claude API feature that constrains JSON responses and strict tool inputs to a schema. The audit compares each entry with the supported identifiers, family by family.

| Family | Identifiers that support structured outputs |
|---|---|
| Sonnet | `claude-sonnet-5-6`, `claude-sonnet-5-5`, `claude-sonnet-5`, `claude-sonnet-4-6` |
| Opus | `claude-opus-5-6`, `claude-opus-5-5`, `claude-opus-5`, `claude-opus-4-8`, `claude-opus-4-7`, `claude-opus-4-6`, `claude-opus-4-5-20251101` |
| Haiku | `claude-haiku-5-5`, `claude-haiku-4-5-20251001` |
| Mythos | `claude-mythos-5-2`, `claude-mythos-5-1`, `claude-mythos-5`, `claude-mythos-preview` |
| Fable | `claude-fable-5-2`, `claude-fable-5-1`, `claude-fable-5` |

Two of these identifiers carry a date suffix, the Opus 4.5 and Haiku 4.5 entries, so the auditor checks that the configuration spells them in full.

Appearing in the table does not mean that all entries troubleshoot alike. Some problems have different causes on Claude 5.5 and earlier models, and enum values that differ in capitalization are one example. The audit therefore asks that each bug report record the model that produced the response.

The same dividing line affects the remedy for a schema that hits the complexity limits or draws `Schema is too complex for compilation.` The general sequence is to restrict strict mode (`strict: true`) to critical tools, then to simplify nested structures, and last to split the work into multiple requests or subagents. For Claude 5.5 and earlier models, the service's notes add one more action, which is reducing optional parameters.